Before release, a tester on a homebrew-competition entry site is building a checklist. The site shows a "confirmed address" tick next to some entrants who log in with Claude accounts, and she needs to know which login paths should produce it.

Signing in with Claude, a Beta Service on Claude Platform, reports this through the ID token's `email_verified` claim. Provided the app requested the `email` scope, a sign-in's token sets it to `true` when the person signed in to Claude in one of three ways:

1. With Google, where Google reports the address as verified.
2. With their organization's single sign-on (SSO), where the address is on one of that organization's verified domains.
3. With an emailed sign-in link or code that Anthropic sent to the address and the person used.

Her checklist should expect no tick when the claim is absent, which means unverified at sign-in.